"Our fetch counter is broken," reads the bug ticket at a company that builds competitor-pricing briefs. The agent clearly opens product pages during its runs, yet the usage panel shows zero fetches next to a healthy number of searches.

The counter is behaving as designed. In Claude Managed Agents, the `session.usage` event includes `server_tool_use` counts with two fields:

- `web_search_requests`, the session's count of web searches
- `web_fetch_requests`, which is informational and currently always 0, because web fetch is not metered

A zero in `web_fetch_requests` therefore says nothing about whether the agent fetched pages, and the team should not build an alert or a client report on it. The panel can keep showing `web_search_requests` and either hide the fetch figure or label it as unmetered. The same totals are on the session object's `usage` field, so reading them there gives the same zero.